**Since the tools run on my servers, a self-hosted sandbox counts as zero data retention, right?**

No. Self-hosted sandboxes in Claude Managed Agents (beta) are not eligible for zero data retention (ZDR). The one exception is self-hosted Managed Agents under Legacy ZDR.

Sessions are stateful resources, and their transcripts persist until you delete them. Hosting the sandbox yourself changes where tool calls execute, but Anthropic still runs the agent, and tool inputs and outputs flow to Managed Agents on Anthropic's side. Note that running only the sandboxes is different from self-hosted Claude Managed Agents, which means running the whole Managed Agents service on your own infrastructure.